**Decision guide: can Delete Spend Limit remove this limit?**

Delete Spend Limit is a beta organization endpoint of the Claude API, called as `DELETE /v1/organizations/spend_limits/{spend_limit_id}`, and it deletes a single spend limit per request. Whether it fits a task depends on the organization type and on which limit is to go.

| Organization | Limit to remove | Deletable with this endpoint? |
|---|---|---|
| Claude Enterprise | Per-user override | Yes |
| Claude Enterprise | Seat-tier row | No |
| Claude Enterprise | Group row | No |
| Claude Enterprise | Organization-level row | No |
| Claude Console | Organization limit | Yes, in an early access preview |
| Claude Console | Workspace limit | Yes, in an early access preview |
| Claude Console | `usage_tier` limit | No |

**Returning one Enterprise member to the inherited limit.** The endpoint fits. A per-user override is a limit set for an individual member, and removing it makes that member fall back to any spend limit inherited at that period.

**Clearing the limit for a whole Enterprise group or seat tier.** The endpoint does not fit, since those rows cannot be deleted through it.

**Removing a Console workspace or organization limit.** The endpoint fits, with the caveat that API deletion of these limits is an early access preview. The `usage_tier` limit stays outside its reach.

A "Yes" in the table does not guarantee success. The call can return HTTP 403 with the code `spend_limits_admin_api_writes_not_enabled`, which means that the organization cannot retrieve, set or delete spend limits with an Admin API credential.